`skills-2025-10-02` is the former beta header of the Claude Skills API. Today the Skills API is out of beta and takes requests with no beta header at all. Including `skills-2025-10-02` anyway does not break a request. It does affect the result, because the response comes back in the old beta shape, which matters to any code that parses it.